A company may want staging and production to have different API keys and separate bills while people sign in through the same SSO. That arrangement is supported: each organization holds its own billing, members, projects, and API keys, while identity, SSO, and SCIM are common. A single key can list them all through the Compliance API. The structure is a set of claude.ai and Claude Console organizations linked under one Claude Enterprise parent organization.